Session information, session events, users and user management each have their own core class in the Zoom Video SDK for Linux, according to the API reference bundled with the Zoom plugin for Claude. Information about a session comes through `IZoomVideoSDKSession`, and event callbacks for session events belong to `IZoomVideoSDKDelegate`. A user is represented by `IZoomVideoSDKUser`, while managing users is the job of `IZoomVideoSDKUserHelper`. Creating a session falls to the SDK's main singleton object, which also handles callbacks and features: `IZoomVideoSDK`.